# Troubleshooting: Claude's inline literature map looks wrong

Claude can draw a map of a set of papers inside a conversation, with clusters (papers grouped by claim) and tension lines (links between camps that disagree). These entries cover common disappointments with the result.

**I got a topic tree with no tension lines.**
Look at the prompt. A request such as "organize these papers" tends to yield an arrangement by topic. Ask instead who is agreeing with whom and where the disagreements are. That phrasing tells Claude to cluster by argument, which is what produces tension lines.

**The map feels generic.**
Claude may be seeing too little. It requires the papers or a consolidated notes file, for example a PDF of notes, attached to the conversation. Supply more of each paper, including abstract, claims and who is cited, and the map will reflect your set more closely.

**Two papers on one subject are in opposite clusters.**
This is expected when the grouping is by argument. The map depicts positions in a debate and not keywords, so a shared subject does not imply a shared camp.

**A paper is in the wrong camp.**
The clusters are Claude's interpretation, one possible reading, and they should be tested against your own understanding. Tell Claude where you would draw the boundary and it redraws. You can ask it to treat a paper as a bridge between two camps and to show how the tension lines change. Pay attention to the disagreement itself: either you were mistaken, or your reading is sharper than Claude's, and in the second case you have an insight to write up.